**A setting that the release doesn't have**

Configuration for self-hosted Claude Managed Agents can contain a setting that doesn't exist in the release being started. Removing that entry and repeating the command that failed resolves the problem. Kubernetes operators find the entry in the server values file, beneath `server.config`. The log identifies the offending name in a line of the form `'server' has invalid keys: {setting}`.